**Choosing how much admin reach a role has**

A member of a Claude Enterprise organization can be given access to an administrative area, such as billing, without becoming an Owner. The amount of access is decided separately for each admin setting while a custom role is being configured. An area can be hidden, visible, or open to management, and the corresponding levels are called No access, Can view, and Can manage. Analytics differs, since it lacks "Can manage" and viewing it isn't read-only. These permissions apply only to members with the "Custom" role.